**Q: I've taught upper elementary science for years and usually weave ideas like cause and effect in quietly. How visible does the `k12-lesson-plan-creation` skill want them to be?**

Fully visible, and voiced by the students. Ideas such as cause and effect are crosscutting concepts (CCCs), and the science reference for Anthropic's skill makes their explicit use a non-negotiable in grades 3–5. Students must name the crosscutting concept themselves, and leaving it implied does not satisfy the requirement. The reference asks two things of teachers: post the relevant CCC, and require students to use it in both discussion and writing.